If a Claude project is meant to be shared with teammates, which is possible on Team and Enterprise plans, look for one control while setting it up. A switch labeled Project coordinator may appear, and it has to be off for the project to be shareable. The rest of the sequence is short: go to Projects, choose New project, type the name, confirm the switch is off if it is shown, and finish with Create project.